**Q: Before I send an effort value to Claude, do I need a toggle in my account or some opt-in flag? I can't find one.**

There is no toggle to find. On models that support it, Claude's effort parameter, which controls how many tokens Claude spends on a response, is always on in both the Messages API and Managed Agents. You only supply a level, and the location depends on the product. In Managed Agents, set `effort` on the agent's model object or in a session's model override. In the Messages API, put it in `output_config.effort`, as in this Python SDK request:

```python
client = anthropic.Anthropic()

response = client.messages.create(
    model="claude-opus-5-6",
    max_tokens=4096,
    messages=[{"role": "user", "content": "Compare REST and GraphQL."}],
    output_config={"effort": "medium"},
)
```